**Decision guide: does the Poptin plugin fit the task?**

Someone who runs popups and forms in Poptin and works in Claude can check a task against the questions below. They concern Pop Ups & Forms - Poptin, a plugin that Poptin makes for the Claude marketplace.

**Is the task about how popups or forms are doing?** Performance analysis is one of the plugin's stated purposes. The skill for it is `analyze-poptin-popups-and-forms`, which uses the connected Poptin account to review the performance and rankings of popups and embedded forms.

**Does an existing popup or form need a change?** The plugin lets users rename, pause, resume, move to another domain, or delete popups and forms that are already in Poptin. These actions sit in the `manage-poptin-popups` skill, which also inspects existing popups and embedded forms. Pausing a popup and later resuming it, for example, are both jobs for this skill.

**Is the question about building or designing a popup?** The management actions apply to existing items. For creation and design, `manage-poptin-popups` is the skill used to explain the current limits.

**Who is the developer, and has Anthropic checked their identity?** Poptin made the plugin, and the listing shows the Verified developer tier. Verified plugins come from developers whose identity Anthropic has verified.

**Where does it appear in the marketplace?** The plugin is listed under both the Marketing category and the Websites category.